**Prompt cache breaks in my Go agent after tool calls**

*I call the Claude Messages API from Go and send the conversation history back each turn. The data in my tool calls hasn't changed, but caching keeps missing. JSON key order is meaningless, isn't it?*

For prompt caching, key order counts. A cache hit requires an identical prompt prefix, and some languages, Go and Swift among them, randomize key order during JSON conversion. The `tool_use` content blocks in your history, which record tool calls, can then serialize differently between requests and break the cache. These two objects carry the same data in different orders:

```json
{"city": "Paris", "unit": "celsius"}
```

```json
{"unit": "celsius", "city": "Paris"}
```

Verify that keys in every `tool_use` block come out in a stable order on each request.